# Kubernetes and Slurm compared under the Binder Gauntlet cluster rules

The Binder Gauntlet cluster guide, in Anthropic's anthropics/life-sciences repository, lets a Claude Code session run the GPU steps of binder design on either scheduler. Pushing steps through a scheduler from Claude Code is, by the guide's own status note, untested, and sites should expect to adjust node selection, storage and the image. The rules pursue the same aims on both systems with different settings.

| Aim | Kubernetes | Slurm |
|---|---|---|
| Say where a command runs | `--context <ctx> -n <namespace>` on every `kubectl` command | Every `sbatch` names the partition |
| Bound the run time | `activeDeadlineSeconds` | `--time` |
| Keep the log | Command tees output to `/work/logs/` | Log written to the shared folder |
| Sign of too little memory | `OOMKilled` | `OUT_OF_MEMORY` in `sacct` |

The first row comes from the rule "Stay in the box", which also forbids relying on the current `kubectl` context and bans cluster-scoped commands entirely.

Kubernetes Jobs carry further requirements under "Bounded jobs only": `backoffLimit: 0`, CPU, memory and GPU limits, `automountServiceAccountToken: false`, no mounted secrets and no network use. The tee to `/work/logs/` exists so that the log survives when a deadline kills the Job.

Memory failures get different remedies. `OOMKilled` refers to host memory and not GPU memory, and the answer is a higher limit, with alignment-based and diffusion-based predictors needing more. A GPU that runs out of memory shows up in the log, and calls for smaller batches or one predictor per job. On Slurm, `OUT_OF_MEMORY` or `TIMEOUT` means `--mem` or `--time` was set too small for the batch, and the guide advises timing one small batch first, sizing from it, and splitting the batch.